How much setup stands between a theater chain's working archive of Claude chats and one that also holds Cowork and Claude Code conversations? The developer expects to rotate secrets and upgrade a client before writing any logic.

Neither step is needed. The archive already calls the Compliance API chat, file, and project endpoints with a Compliance Access Key that has the `read:compliance_user_data` scope. The session endpoints use the same key and the same scope, so there is no new key, scope, setting, or client update.

The remaining work is the calls themselves: `/v1/compliance/apps/sessions/local` for sessions on users' machines and `/v1/compliance/apps/sessions/remote` for sessions in the cloud. These endpoints are limited to Claude Enterprise organizations, and some products are covered in beta.